Some of the Claude API data for a subtitle-translation tool sits in customer-owned storage, meaning storage that belongs to the company rather than to Anthropic. The developer who built the team's weekly report sees no staff-view entries relating to that data and is about to write "zero views confirmed."

That wording claims more than the feed shows. The entries he is counting are `anthropic_access` activities from Access Transparency, the feature for eligible customers that logs views of covered content by Anthropic employees in the Compliance API Activity Feed. On Claude Platform (the Claude API), Access Transparency has no record for data in customer-owned storage.

An empty result for that data reflects a limit of coverage rather than a measurement. His report should mark the customer-owned storage portion as not covered by Access Transparency and count activities only for covered content.